For each line of an RFQ (request for quotation), `quote-build` in the Claude for Manufacturing plugin receives geometry inputs and geometry path, part and description, revision, material, finish, certifications, quantities with breaks, a per-line delivery date, key specs and tolerances with the reading basis of each, and, for a repeat part, estimated annual usage. Above the lines sit the customer and contact, RFQ reference, received and due dates, and the stated payment, freight, packaging and liability terms. All of this makes up the intake form, defined in `shared/contracts/intake-form.md` and produced by `customer-inquiry-intake` to match precisely what `quote-build` takes in.